For a geography presentation, a student named Kofi needs a few countries and some figures on geothermal power. His first draft for Claude is chatty: "I was reading about renewable energy and geothermal energy sounds neat. What countries use it?" It does not say how many countries he wants or that he needs numbers.

This wording is the weak example in Anthropic's "Building with the Claude API" course, which recommends direct prompts, meaning instructions rather than questions, opened with an action verb. The better prompt for Claude is:

```
Identify three countries that use geothermal energy. Include generation stats for each.
```

The remark about his reading is gone, and the question has turned into two instructions, each starting with a verb. Kofi's prompt now fixes the count at three and asks for generation statistics for every country.